Client SDKs from Anthropic cover many popular languages for work with the Claude API: Python, TypeScript, C#, Go, Java, PHP, Ruby and Rust are among them. The Rust SDK is in beta. Three capabilities come built into the SDKs, namely streaming, retries and error handling, so an application that installs one has them available from the library.